**Q: Our margin isn't one flat number. One customer gets a lower one and prototypes run higher. Can Claude for Manufacturing handle that?**

It can. The plugin holds margin rules as JSON because margin is rarely one number. A `default` margin sits alongside `by_customer` and `by_job_type` objects that hold the margins that differ. The shape is the same in both storage routes. The plugin's own example as an environment variable is:

```
MFG_MARGIN_RULES='{"default":0.32,"by_customer":{"EXAMPLE-AEROSPACE":0.28},"by_job_type":{"prototype":0.45}}'
```

And as a confirmed plant profile line:

```markdown
- **Margin rules:** confirmed `{"default":0.32,"by_customer":{"EXAMPLE-AEROSPACE":0.28},"by_job_type":{"prototype":0.45}}` - given by Pat Doyle, 2026-10-02
```

In that example the default margin is 0.32, the customer EXAMPLE-AEROSPACE gets 0.28, and prototype jobs get 0.45.